"Should we take Social Security at 62?" is one of two anticipated client questions in the fictional Miller sample of `/pre-meeting` output in Anthropic's Claude for Financial Advisors plugin. In that invented household, Jordan is 61 and turns 62 in March. The prepared response recommends neither claiming nor waiting. It says only that claiming age is worth modelling in the planning software, including how long either spouse expects to keep working.